**One turn answered without earlier reasoning, then both sets return**

A response arrives from a different Claude model than the one you requested, and it didn't use the earlier thinking blocks. On a later request to your original model, Claude has both models' thinking available. This is the expected pattern for a fallback after a refusal under preserved thinking: no permitted fallback model can read the thinking of the model that refused, while the requested model can read both.